About 90 seconds cold and about 25 seconds on later runs is how long it takes to reach `▸ ready`, with dependencies installed, the local Minecraft server and bot running, and the bot joined to the event relay. Running `./setup.sh` directly gets there but leaves any troubleshooting to the participant. The other route has Claude repair what breaks, including Java, npm, ports, PEP-668 and stale processes: start `claude --permission-mode acceptEdits`, which avoids confirming every shell step, and enter `/cwc-setup`. Both routes use the same script, the setup step of Anthropic's Agent Battle workshop.